A metric drifting the wrong way without any alert, an alert that nobody opened a thread for, a `lessons.md` entry tied to no incident: mismatches like these usually turn out to be what the next on-call should watch in the coming week. Finding them requires comparing the shift's inputs against one another rather than reading each alone. Anthropic's On-Call Kit calls them orphans, and its `handoff` skill, the instruction file for the weekly on-call handoff, has Claude cross-reference its inputs to surface them as "watch this week" candidates.